**Q: New here, and I mostly read my Claude recap on my phone. Where do I go to export my data so I have a copy of it?**

Use Claude on the web or the Claude Desktop app, since those are the places where you can export your data. The monthly recap itself can be viewed more widely: on the web, Claude Desktop, and Claude for iOS and Android, with a Free, Pro, Max, or Ultra plan and memory turned on. Recaps are saved, and you normally see the same one for a period on all your devices. The export includes your saved recaps, apart from those you deleted and certain ones the app hides, such as a recap replaced by a newer one for the same months.